Re-enabling dynamic workflows on a Claude Managed Agents (beta) agent takes more than flipping one value. Going from `disabled` to `enabled` changes the member's `type`, and a member whose type changes is replaced whole even though the rest of the block merges. The `agents.update()` call therefore needs to include that member's `inline_agents` and `predefined_agents`. Any `predefined_agents` list in the call must also be complete, because it overwrites the stored one. Both are exceptions to the level-by-level merge of `multiagent_20261001` updates.